An open-source contributor with a background in genomics hopes to run a kind of sequencing analysis other than gene expression, variant calling or chromatin accessibility, and she wonders how much Anthropic's tooling covers. The disclaimer of the nextflow-development skill, part of the bio-research plugin in the knowledge-work-plugins repository, states its scope. It describes the skill as a prototype example demonstrating how to integrate nf-core bioinformatics pipelines into Claude Code for automated analysis workflows.

The current implementation supports three pipelines: rnaseq, sarek and atacseq. Her analysis falls outside those three, so the skill does not support it as written. The disclaimer presents the three pipelines as a foundation that enables the community to expand support to the full set of nf-core pipelines, which leaves further pipelines as work for contributors like her.